**Q: My Claude Code plugin command works when I run it from the plugin's own folder. That's enough testing, isn't it?**

Not according to the testing tips in the command-development skill of the plugin-dev plugin (anthropics/claude-plugins-official). Running the command with the plugin installed is the first step that the skill's examples recommend:

```bash
cd /path/to/plugin
claude /command-name args
```

They also recommend testing the command across different working directories, for example a temporary directory and another project:

```bash
cd /tmp && claude /command-name
cd /other/project && claude /command-name
```

In these lines, `/command-name` stands for your slash command and `args` stands for its arguments. The same list of tips covers verifying that `${CLAUDE_PLUGIN_ROOT}`, the variable for the plugin's root, expands, and checking that the plugin's resources exist.